Before a company-wide launch, an administrator at a publishing house drafts her questions. Can she limit how much one person uses, restrict which MCP servers staff connect, post a notice to everyone, and switch features off?

Claude Desktop on third-party (3P), the deployment mode that routes inference through a provider the organization configures, has an administration feature for each: per-user usage caps, an MCP server allowlist, an organization announcement and feature toggles.

The remaining administration features are the admin console, endpoint or gateway configuration, distribution of skills, hooks and plugins, skill scanning, a status line, ready-made projects for users, incognito chats for users, auto-updates, user management via UI, and RBAC (role-based access control). Data retention policies are available as well. User management via UI and RBAC come through the Enterprise Admin Console, while MDM or bootstrap server deployments manage access through those channels.